The agent server behind a pet-grooming booking app is two releases old, and its developer hopes to leave it alone while updating only the sandbox pods for a coming Google Kubernetes Engine (GKE) upgrade. Self-hosted Claude Managed Agents doesn't support that shortcut for the move from Agent Sandbox `v1alpha1` to `v1beta1`.

The server must already run the latest release before the sandboxes move. That release's archive has to be on hand, with its images pushed to the registry that the cluster pulls from.

Each environment's sandbox values file, `cma-values.yaml`, must then agree with the server. He opens every one and makes two checks:

- Any `image.tag` or `image.references` matches the server's release.
- `gke.sandboxAPIVersion` is removed if it was set.

These edits come before the sandbox chart's `helm upgrade` for that environment.